**Q: Chatty question, sorry: I'm writing the handover notes for our Claude Models on Google Cloud (Anthropic managed) setup. For adding a workspace or bringing our own encryption key, do I point the next person to an API or a UI?**

Point them to the Claude Console for both. Most Admin API endpoints are not offered on Claude Models on Google Cloud (Anthropic managed), and Admin API keys don't work there. Workspaces are managed in the Console, and the whole CMEK (customer-managed encryption key) sequence happens there too: register the key, verify it, attach it. The API portion of your notes can cover reporting, since the usage and cost analytics endpoints (beta) and the legacy usage report are callable with Google Cloud credentials.